Setting up Claude for Slack, an admin named Gareth finished Sentry quickly by creating a service account. Then he reached Linear and found no such option.

Claude Tag connectors, which hold Claude's own credential for each tool, follow two patterns for SaaS products:

- **Tools with native service accounts (Datadog, Snowflake, Sentry):** create a service account in that tool's admin, scope it to the project or to a read-only role, and use its API key.
- **Tools without service accounts (Linear, Asana):** create a dedicated user seat for the agent and use a personal access token from that seat.

Gareth's Sentry setup matches the first pattern. For Linear he adds a new seat just for Claude and generates the token from it. He should not use a token from his own seat, since anyone in a channel where the connector applies can use the credential through Claude.